Web scraping, crawling, data extraction and web automation are the four activities that one connector listing in the Claude marketplace uses to describe its tool catalog. The same listing claims that this catalog is the largest marketplace of such tools in the world. The marketplace being described is Apify, and the claim appears on the page for the Apify connector.